**Troubleshooting: the wrong credential in the wrong place (self-hosted Claude Managed Agents)**

Self-hosted Claude Managed Agents means that you run the Managed Agents server (`cma-server`) and the workers, which are the programs that poll the server and run the agent's shell and file tools. When one connection in the deployment fails to authenticate, check first that the caller holds the credential meant for that connection.

**An application, `ant`, or `cma-server-admin` cannot authenticate to your server.**
All three use the server API key, the credential for requests to your server. Code moved over from Anthropic's hosted service may still be configured with a Claude API key. On your own server, the key generated during setup does that job, so configure the client with it.

**The server's model calls fail to authenticate.**
Look at the inference credential, which the server holds and uses for calls to your inference provider. Confirm that it matches the provider you configured. It might be a Claude API key, a credential from your cloud provider, or the token your model gateway accepts. Copying it to applications or workers will not help, because they have no need for it.

**A worker cannot reach its work queue.**
Polling workers authenticate with an environment key. Each such key covers the work queue and the sessions of a single environment, so verify that the worker holds the key for the environment it is supposed to serve. The admin CLI, `cma-server-admin`, creates environments and their environment keys.